**`tools` and `skills` lists that use globs in `ant apply`**

The `tools` list of an agent file for `ant apply` (`ant` CLI 1.30.0 or later) accepts inline tool entries and file paths side by side. A glob, a path with a wildcard, works there and under `skills`.

```markdown
---
name: Code reviewer
model: claude-opus-5-6
tools:
  - type: agent_toolset_20260401
    configs:
      - name: web_search
        enabled: false
      - name: web_fetch
        enabled: false
  - ./tools/*.json
skills:
  - ../skills/*
---

You review pull requests for correctness, security, and readability.
```

Here `../skills/*` references each skill under `skills/` and passes over other matches such as a README. A path or glob with no match at all is an error for this Claude API agent.